Building modular AI applications is the purpose of MCP as Claude Academy presents it in its course on Claude and Amazon Bedrock. Over 12 lessons, developers learn to implement both servers and clients, to define their own tools and resources, and to handle the integration lifecycle in full. These lessons sit in "Claude with Amazon Bedrock", in the module that carries the protocol's full name, "Model Context Protocol".